Trade-offs are easy to miss when an eval round for a Claude app lists only raw values. Consider sample figures, illustrative and tied to no specific model: with `effort=medium`, cost per run drops from $2.60 to $1.40, s/turn goes from 19.8 to 11.2, and test rises from 0.62 to 0.68. Showing the cost as 0.5× with a down marker makes the halving obvious. The hill-climb status table adds such baseline-relative multipliers to its `$/run`, tool calls and out toks columns after round 0, with up or down markers on notable shifts.